`code_execution_20250825` is a `type` value for the code execution tool, which has to appear in the `tools` array of any Claude Messages API request that uses Agent Skills. Agent Skills are folders of instructions, scripts, and resources, and they run in that tool's environment. Naming them in `container` covers only half of the setup. The other half, as a Python argument to `client.messages.create`, looks like this:

```python
tools=[{"type": "code_execution_20250825", "name": "code_execution"}]
```